**Where a Claude Code channel sends Claude's reply outbound**

Once Claude calls the `reply` tool of a two-way Claude Code channel (an MCP server; research preview), the server must deliver the message. It compares `req.params.name` with `'reply'`, takes `chat_id` and `text` out of `req.params.arguments`, and passes them to `send()`, its own outbound code that might POST to a chat platform. It answers with `{ content: [{ type: 'text', text: 'sent' }] }` and throws on an unknown name. This logic lives in the handler for `CallToolRequestSchema`, shown in TypeScript on the `Server` instance `mcp`:

```ts
mcp.setRequestHandler(CallToolRequestSchema, async req => {
  if (req.params.name !== 'reply') throw new Error(`unknown tool: ${req.params.name}`)
  const { chat_id, text } = req.params.arguments as { chat_id: string; text: string }
  send(`Reply to ${chat_id}: ${text}`)
  return { content: [{ type: 'text', text: 'sent' }] }
})
```